On Monday morning Felix, who supports a sales team's tools, learns that a cleanup script removed the video of an important customer demo. He needs to know how to bring it back through the API.

The Zoom Meetings API recovers recordings with PUT requests to a status path. The partner-built Zoom plugin's Meetings reference, in Anthropic's anthropics/knowledge-work-plugins repository, lists two under the Cloud Recording tag:

```
PUT /meetings/{meetingId}/recordings/{recordingId}/status
PUT /meetings/{meetingUUID}/recordings/status
```

The first recovers a single recording and has the operation ID `recordingStatusUpdateOne`. The second recovers meeting recordings and is called `recordingStatusUpdate`. Their identifiers differ: the single-recording call takes `{meetingId}` plus `{recordingId}`, while the meeting-level call takes the meeting UUID. Felix picks the first if one file is missing and the second if he wants the meeting's recordings back.